Guidance is most useful while the plan is still open, so there is a window for the opening consult. It begins once the executor model has oriented itself by locating files, fetching a source, or seeing what is there. It ends when the executor starts to write, settles on an interpretation, or builds on an assumption. A Claude Haiku 4.5 executor on coding work is directed to call the higher-intelligence advisor model inside that window by the Haiku coding prompt, Anthropic's alternative system prompt for the beta advisor tool on the Claude API.